**Decision guide: does the Claude for Healthcare fraud-detection skill fit your task?**

Anthropic publishes this skill in its Claude for Healthcare plugin (GitHub repository anthropics/healthcare). The plugin is experimental and provided as-is for evaluation against test or sandbox systems. Five questions help to judge the fit.

**Do you need to stop claims before payment?** If so, this is the wrong tool. The skill is not a real-time edit engine or a pre-pay claims editor. It performs a retrospective sweep and generates leads for a special investigations unit (SIU).

**Do you need a verdict?** The skill gives none. Built for payers, it converts a claims dump into investigator-ready referral packets about possible fraud, waste and abuse. Its wording is "indicators consistent with [scheme]", the outputs are for SIU review only, and each one calls for human investigation.

**Which line of business do you screen?** Medicaid and Medicare are both supported. One `lob` flag selects the right NCCI coding-edit tables, state exclusion lists and state policy text.

**Can your claims be mapped to the schema?** An 837/encounter feed has to be arranged into six tables described in `claims-schema.sql`: `claims`, `claim_lines`, `claim_dx`, `members`, `enrollment` and `inpatient_stays`. They are stored in `~/.claude/data/healthcare/fraud-detection/data-cache/corpus.duckdb`, and LOAD-CLAIMS.md describes the process.

**Do you hold a CPT license?** CPT codes and descriptions are copyright of the American Medical Association (AMA), and using CPT in this tool requires a valid AMA CPT license. The README notes that payers processing claims typically hold one. The NCCI, PFS and MCD datasets that the tool ingests carry the AMA's standard license notice. The tool redistributes no CPT content and reads the files that you fetch under your own license.